A freelance video editor is building a coffee roaster's campaign: a spoken ad, a composite photo of three bags, and a cheap silent loop of steam. She wonders which hosted model does each job when Claude works through the QuickDesign CLI skill, part of the `quickdesign` plugin in the claude-plugins-community repository.

The skill gives each model a role. Seedance 2.0 R2V (reference-to-video) is the default for UGC, promo and talking-avatar video, so it handles the spoken ad. Nano Banana 2 is the default for image edits and multi-reference product composition, which covers the three bags. Kling 3 Pro is the budget alternative for loops and non-spoken b-roll, matching the steam clip. Seedance 2.0 I2V (image-to-video) is marked niche and is used only on explicit user opt-in, so it stays unused unless she asks for it by name.